When payments to one vendor always belong in the same category, a business owner can tell Claude to remember the pattern as a rule. No rule takes effect until the owner has approved it. This is how the QuickBooks in Claude plugin, from Anthropic and Intuit, learns the way a business operates.